# Two Engagement Listeners Compared

The Contact Center web example in the Zoom plugin, a partner-built Claude plugin in anthropics/knowledge-work-plugins, registers two event listeners on `zoomSdk`. Both work with `stateByEngagement`, a `Map` of app state keyed by engagement ID, and `currentEngagementId`, the ID of the active engagement. The helper `ensureState(id)` adds a default entry to the map when none exists.

```javascript
zoomSdk.addEventListener("onEngagementContextChange", (evt) => {
  currentEngagementId = evt?.engagementContext?.engagementId || "";
  if (currentEngagementId) ensureState(currentEngagementId);
  render(currentEngagementId);
});

zoomSdk.addEventListener("onEngagementStatusChange", (evt) => {
  const state = evt?.engagementStatus?.state;
  if (state === "end" && currentEngagementId) {
    stateByEngagement.delete(currentEngagementId);
  }
  render(currentEngagementId, state);
});
```

| | `onEngagementContextChange` | `onEngagementStatusChange` |
|---|---|---|
| Field read | `engagementContext.engagementId` | `engagementStatus.state` |
| Changes `currentEngagementId` | Yes | No |
| Effect on the map | Ensures an entry exists | Deletes the current entry |
| Condition for that effect | An ID is present | State is `"end"` and a current ID is set |
| Render call | `render(currentEngagementId)` | `render(currentEngagementId, state)` |

The context listener decides which engagement the app is showing. It takes the ID from the event, prepares state for it when the ID is not empty, and re-renders for that engagement.

The status listener handles cleanup. Its deletion needs both conditions to hold, while its render call sits outside the `if` block and runs on every status change, whatever the new state is.

Each listener reads its payload with optional chaining (`?.`), which yields `undefined` instead of throwing when a level is absent. Only the ID has a fallback value: `|| ""` turns a missing engagement ID into an empty string. The example reads the same two field paths from the SDK's API responses as well.